**Q: If my design also scores well against the mouse version of the target, is that a specificity failure in binder-gauntlet?**

Usually not. Check A6 of the binder-gauntlet skill, in Anthropic's anthropics/life-sciences repository, says cross-reactivity with mouse and cynomolgus orthologs (the same protein in those species) is usually wanted for animal models and should be reported as such.

Low confidence is the desired result for the other part of the panel: the target's closest human paralogs, same-family domains and 1–2 unrelated same-fold decoys. Each design is co-folded against all of these, and A6 runs when the sequences are available or can be staged. Claude is also told to state the limit plainly: co-folding confidence discriminates on-target from off-target only roughly.